`sandbox_egress_restricted` is an error code that the Claude Admin API's Archive Tunnel Certificate endpoint can return, and it comes with HTTP status 403. The code appears in the response body as the value of `error.details.error_code`. Like any method, this endpoint can also return the general HTTP errors. The endpoint, `POST /v1/organizations/tunnels/{tunnel_id}/certificates/{certificate_id}/archive`, archives an MCP tunnel certificate; it is in beta and is deprecated in favor of `/v1/tunnels` on the Claude API.